**Q: Once I pass `Tools` to `client.Messages.New`, my Go function gets executed automatically, right?**

No. In the Anthropic Go SDK's tool-calling pattern built on `client.Messages.New`, your application runs each requested tool itself, choosing it by switching on `block.Name`. An unbounded `for` loop repeats the request with the updated messages and the same `Tools`:

```go
for {
	message, err := client.Messages.New(context.TODO(), anthropic.MessageNewParams{
		Model:     anthropic.ModelClaudeOpus5_6,
		MaxTokens: 1024,
		Messages:  messages,
		Tools:     tools,
	})
	if err != nil {
		panic(err)
	}
	messages = append(messages, message.ToParam())
	toolResults := []anthropic.ContentBlockParamUnion{}

	// for each anthropic.ToolUseBlock: switch block.Name,
	// e.g. case "get_coordinates", run it, append to toolResults

	if len(toolResults) == 0 {
		break
	}
	messages = append(messages, anthropic.NewUserMessage(toolResults...))
}
```

A response without any tool use block leaves `toolResults` empty, which ends the loop.